**Q: What falls outside the scope of the preserved-thinking conversation check altogether?**

Two large areas do. On models with preserved thinking, such as Claude Opus 5.5, the Claude API verifies that a replayed `thinking` block still matches the conversation that produced it, and this check reads only `system`, `tools` and `messages`. Other request parameters are ignored. A separate model check decides whether the current model can read the block at all.

The second area is older history: the check on `messages` restarts at the last threshold compaction block, which comes from the API's own compaction, so messages before it are not compared. The request-diffing script `prefix_diff.py` follows the same rule and says when it compared from such a block. Client-side compaction that rewrites earlier turns is still an edit.